Two companies have merged, and a telecom engineer must produce an inventory of every phone number on the Zoom account, including those transferred in and those connected through carriers. He wants to script it and needs the right permission.

According to the Classic OAuth Scopes reference in the Zoom plugin, part of Anthropic's knowledge-work-plugins repository, the scope to look at is `phone:read:admin`, a named permission described as "View all users' phone information". Its number APIs include List phone numbers, Get a phone number, List ported numbers and Get ported numbers details. Its carrier-related APIs include List peering phone numbers, List carrier peering phone numbers, List BYOC SIP trunks and List SIP groups. The single-user scope `phone:read` lists none of these eight. His script can begin with List phone numbers and use Get a phone number for individual entries.